**I edit video for a living, and stitched AI clips usually look stitched. What does QuickDesign say about making the cuts feel deliberate?**

The QuickDesign UGC video pipeline document lists visual coherence as one advantage of its multi-segment Seedance 2.0 reference-to-video method over text-to-speech and lipsync chains. Its argument is that angle and framing changes between segments are intentional cinematography, so that "Cuts feel like director's choice," while the voice character stays one person throughout. It supports two transition styles. Angle-cut uses reference images edited with nano-banana-2. Framing-progression reuses the same source image and gives only the middle segments explicit closer framing. The coherence advantage is the document's own claim.